# Which Arm Printed That? A Guide to Message Batch Logs (Anthropic Rust SDK)

The loop below reads the results of a finished Message Batch, a group of Claude API requests submitted together, and prints one line per request. The `results` variable comes from `batches.results(&batch.id).await?`.

```rust
while let Some(line) = results.try_next().await? {
    let id = line.custom_id;
    match line.result {
        MessageBatchResult::Succeeded(result) => match &result.message.stop_reason {
            Some(StopReason::EndTurn) => println!("[{id}] {}", result.message.text()),
            other => eprintln!("[{id}] Stopped: {other:?}"),
        },
        MessageBatchResult::Errored(result) => {
            eprintln!("[{id}] {:?}", anthropic::ErrorEvent::from(&result.error).kind());
        }
        other => eprintln!("[{id}] {}", other.kind()),
    }
}
```

**The bracketed prefix.** It is the `custom_id` that the program set with `BatchCreateRequest::builder().custom_id(id)` when building the request. Seeing `request-2` above `request-1` is normal: results arrive in any order, so the prefix identifies the request and the line's position does not.

**A line of answer text on standard output.** The request succeeded and its message ended with `StopReason::EndTurn`. This is the only arm that prints `result.message.text()`.

**A line containing `Stopped:`.** The result was still `Succeeded`, yet the message ended for some other reason, for example a refusal or a cutoff. The inner `other` arm prints that stop reason.

**A line showing an error kind.** The request failed and arrived as `MessageBatchResult::Errored`. The printed value is what `.kind()` returns on the `anthropic::ErrorEvent` made from `&result.error`.

**A line from the last arm.** Canceled and expired requests match neither `Succeeded` nor `Errored`, so they fall through to the outer `other` arm, where `other.kind()` names the kind of result.

Note that the two arms named `other` hold different things. The inner one holds a stop reason, and the outer one holds a whole `MessageBatchResult`.